**Is `ending_at` "now" when omitted? Claude Enterprise Analytics API, usage report.**

Only sometimes. On the cost and usage endpoints, a missing `ending_at` defaults to the earlier of two moments: the current time, or 31 days after `starting_at`. With a `starting_at` from three months ago, the range stops 31 days in and never reaches today. With a `starting_at` from five days ago, the current time comes first, so the range runs up to now.

Watch for incomplete data in that default range. It can extend past `data_refreshed_at`, the timestamp included in cost and usage responses, and data after that time is incomplete. Data from before the timestamp might be incomplete as well.